**Q: `sessions_started_total` keeps going down on our dashboard instead of accumulating. We run Claude Code self-hosted runners with `--capacity 1` and default drain settings. Is it trustworthy?**

It shows up reliably, but it doesn't mean what the name suggests in your setup. With `--capacity 1` and the default `--drain-grace-sec 0`, you have a one-shot Claude Code self-hosted environment (public beta, Team and Enterprise plans), where each runner process exits moments after its one session ends.

The runner increments `sessions_started_total` when the session's child process spawns, and the value stays visible for the life of the session, so Prometheus scrapes catch it. Once the runner exits, its series disappears. On a one-shot environment, the metric therefore reads closer to "sessions currently running" than to a cumulative count of sessions started.